**Q: I assumed turning on compaction would make my agent finish in fewer steps, since it has less to read. Is that right?**

Not necessarily. A smaller context does not mean fewer turns. In the Claude Cookbook demo published March 20, 2026, the baseline research agent completed in 5 turns, while the run using Claude API compaction (`compact_20260112`, beta `compact-2026-01-12`) took 7.

Compaction fired at turn 4, replacing the history with a model-written summary. The agent then made two `search_files` calls, at turns 5 and 6, before giving its final answer at turn 7. Those later turns were small, each under 6,000 tokens of context, compared with a baseline peak of 335,279. The gain in that run was lower context size, not a shorter run.